`read:compliance_org_data` and `read:org_audit` are the two scopes that open the Security posture results endpoint (`/v1/compliance/organizations/{organization_id}/security_posture`) in Claude Platform's Compliance API. Either one is enough. The scope must be held by a Compliance Access Key, and that key must also cover the organization named in the path. Coverage depends on the kind of key: one issued for the parent organization can name any linked organization, and one issued for a single organization is limited to that organization alone.